`prompt.attachment` hooks in Claude Code mods can rewrite an attachment or leave it out. Version 2.1.333 (November 30, 2026) changed them so that a resume reuses the hook's earlier rewrite or leave-out without asking again. Two exceptions apply: a new mod hooks it, or this call is made:

```js
$.ui.invalidate('prompt.attachment')
```